**The question someone answered last month**

Andre, a junior designer, asks in a Slack channel which font the team settled on for invoices. He tags no one and plans to search old messages if nobody responds. A brief answer appears in a thread under his message, posted by **Claude**.

This is one of the things Claude Tag may do under **Respond automatically**, the default option of the channel's **How Claude participates** setting. Claude may post a short reply on its own when two conditions hold: it already has the answer, from the channel's history or its memory, and the answer fits in one message. Replies of this kind carry the plain name **Claude**.

Such a reply is possible and never promised. For a question that can't go unanswered, Andre should include `@Claude`, which guarantees a reply in a channel.